**Q: My team does everything through Amazon Bedrock. A colleague told me we can get Claude Fable 5.1 there without going to Anthropic's own API. True?**

A: True. Anthropic's changelog lists four places where Claude Fable 5.1 is available: the Claude API, Amazon Bedrock, Google Cloud, and Microsoft Foundry. Bedrock is one of them, so your colleague has it right, and teams that work on Google Cloud or Microsoft Foundry are covered as well.

That list is stated for Fable 5.1, the successor to Claude Fable 5 for long-running agentic coding, knowledge work, and research. Claude Mythos 5.1 shipped at the same time, but Anthropic describes it as being for Project Glasswing participants.